**Review of an incident runbook for self-hosted Claude Managed Agents**

The draft covers pausing an agent, which interrupts its running sessions and blocks new work until it is unpaused. These comments need addressing.

**Draft: "Pause the agent; everything comes back on unpause."** Correct this. The pause ends the sandbox of every session the agent has, idle or active, plus those of coordinators' sessions where the agent is running a command. Processes, logs and files outside a `/workspace` volume do not return.

**Draft: "Click Pause agent in the console."** State the conditions. The console route applies when the server's console shows risk detection and the agent is neither archived nor paused. The steps are to open the agent under **Agents**, verify its ID in the URL, click **Pause agent** and confirm. Add the HTTP request as the alternative:

```bash
curl "$ANTHROPIC_BASE_URL/v1/agents/agent_local_011CYm1BLqPXpQRk5khsSXrs/pause" \
  -sS --fail-with-body -X POST \
  -H "x-api-key: $ANTHROPIC_API_KEY" \
  -H "anthropic-version: 2026-10-21" \
  -H "anthropic-beta: managed-agents-2026-04-01"
```

**Draft: "Close the incident when the agent shows paused."** Too early. A pause can't stop a compromised sandbox, and three situations let a sandbox outlast `paused`: a terminated, archived or deleted session; a worker that has lost contact with the server; and a force-stopped work item. Code in the sandbox can force-stop its work item, which matters when the sandbox is the suspect. Add a step to inspect running containers or pods and stop the sandbox by hand where needed.